**I want five parallel reviewers. Do I list the same agent five times on the roster, and how big can the roster get?**

One entry is enough. In a Claude Managed Agents (beta) multiagent session, the roster in `subagents.predefined_agents` names the agents a coordinator may spawn, and any rostered agent can be spawned many times. The roster holds up to 20 entries, and at most one of them can be `{"type": "self"}`, the coordinator itself. In this Python value, `reviewer` and `test_writer` are agents created earlier:

```python
multiagent = {
    "type": "multiagent_20261001",
    "subagents": {
        "type": "enabled",
        "predefined_agents": [reviewer.id, test_writer.id, {"type": "self"}],
    },
}
```

That uses three of the 20 slots. Ask for five reviewers in the coordinator's `system` prompt.